Any feature of the Claude for Office add-in can be tied to the document a user has open: an `access_policies` statement with the effect `deny` switches the feature off for as long as a matching document is open. The broadest version of this control determines whether the add-in runs on that document at all, judged by the document's Microsoft Purview sensitivity label or by its path. That kill switch is the action called `addin.access`.